**Where to find fixes for locked, damaged or scanned PDFs**

A PDF may be protected by a password, it may be corrupted, or it may be a scan that causes trouble for text extraction. Those three cases are the ones given worked fixes in Anthropic's PDF skill: decryption for the first, repair for the second, and a fallback to OCR (optical character recognition) for the third. The fixes appear under the subheadings "Encrypted PDFs," "Corrupted PDFs" and "Text Extraction Issues," grouped as "Troubleshooting Common Issues" in `skills/pdf/REFERENCE.md` of the anthropics/skills repository on GitHub.